**Does an outsider with just the link get the full experience of my Claude artifact?**

They get a reduced one. Someone who opens an "Anyone with the link" artifact from outside your organization, or without signing in, sees the artifact, but the parts that use connected apps or Claude don't work. They can't see or add comments either.

If the artifact saves information, outsiders can read it once they sign in to Claude but can't change it. Visitors who aren't signed in can't see it at all, so an artifact that keeps most of its content there shows them little or nothing until they sign in.

On Pro, Max, and Ultra plans, "outside your organization" means anyone other than you.